**SEP-1303 keeps existing MCP error types and formats**

SEP-1303 is the Model Context Protocol (MCP) proposal, created 2025-08-05 and marked Final, that moves tool input validation errors into the Tool Execution Error category. It maintains all existing error types and formats. Protocol Errors remain standard JSON-RPC errors for issues like unknown tools and server errors, and Tool Execution Errors remain tool results with `isError: true`. The proposal states that it improves behavior without breaking existing implementations. Because it is preserved as a historical record, authoritative requirements come from the current MCP specification and its changelog.